**No Claude Code prompt on one of my findings**

*Other risk detection findings let me send the fix to Claude Code. This one recommends removing a memory and offers no prompt. Self-hosted Claude Managed Agents.*

That's expected. Fixes that change a memory or pause an agent come without a prompt, so make this change yourself in the memory store.

For findings that do have one, **Open in** under **Fix with Claude Code** sends the prompt to either Claude Code in the terminal or Claude Desktop. The prompt asks Claude Code for three things: confirm the finding, propose the smallest change, and wait for your approval. A fix such as changing a tool's permission is neither a memory change nor a pause, so it's outside that exception.